**Two endpoints named "List all schedule agents": a comparison**

The Zoom Workforce Management API contains two separate operations with an identical summary. The Zoom plugin in Anthropic's knowledge-work-plugins repository lists both in `workforce-management.md`, the endpoint reference of its rest-api skill. Both use GET, and they differ in tag, path and operation ID, the name that identifies an operation in Zoom's OpenAPI document.

| | Reports endpoint | Schedules endpoint |
|---|---|---|
| Method and path | `GET /workforce-management/reports/schedules/agents` | `GET /workforce-management/schedules/agents` |
| Summary | List all schedule agents | List all schedule agents |
| Operation ID | `listScheduleAgents` | `listSchedules` |
| Other operations in the tag | One | None |

The Schedules tag consists of `listSchedules` alone. The Reports tag has a second member, `GET /workforce-management/reports/adherence/agents`, whose operation ID is `listAdherenceAgents` and which lists agents' adherence data.

Together these two tags supply three of the 12 operations that the reference counts for the API. The other nine belong to Organizational Groups (5), Forecasts (2) and Imports (2), which brings the total to 5 tags and 9 path templates.

Since the summaries match, the path or the operation ID is what tells the two calls apart: the Reports path contains the segment `reports/`, and the Schedules path does not. The reference describes its own purpose as endpoint discovery and inventory. It treats the rest-api skill's `examples/` folder as a place for orchestration patterns, and says that folder should not serve as the canonical source of path names.